**My wrapper streams everything, and now the warm-up errors out**

*Hi all! Our chat app sends every Claude API call through one function that turns streaming on. I added a startup call with `max_tokens: 0` to fill the prompt cache and got `invalid_request_error`. What did I break?*

Streaming is the conflict. A `max_tokens: 0` request can't be streamed, and the Claude API rejects it whenever `stream: true` is set. Route the pre-warm around your wrapper or add a way to disable streaming for that one call.

You lose nothing by doing so, since a pre-warm generates no text. The API runs prefill (it processes the prompt), writes the cache at your `cache_control` breakpoint, and returns immediately with `content: []`, `stop_reason: "max_tokens"` and a populated `usage` block.